**We run on Claude Platform on AWS. Is updating a memory the same request with my API key as a bearer token?**

The host and the authentication both differ. On Claude Platform on AWS, the beta Update a Memory request goes to an `aws-external-anthropic` host and is signed with your AWS credentials:

```bash
curl https://aws-external-anthropic.$AWS_REGION.api.aws/v1/memory_stores/$MEMORY_STORE_ID/memories/$MEMORY_ID \
    -H 'Content-Type: application/json' \
    -H 'anthropic-version: 2026-10-21' \
    -H 'anthropic-beta: agent-memory-2026-07-22' \
    --aws-sigv4 "aws:amz:$AWS_REGION:aws-external-anthropic" \
    --user "$AWS_ACCESS_KEY_ID:$AWS_SECRET_ACCESS_KEY" \
    -H "x-amz-security-token: $AWS_SESSION_TOKEN" \
    -H "anthropic-workspace-id: $ANTHROPIC_AWS_WORKSPACE_ID" \
    -d '{}'
```

The `--aws-sigv4` and `--user` flags make curl sign the request. Your session token travels in `x-amz-security-token`, and your workspace ID in `anthropic-workspace-id`. The region appears twice, in the host and in the signing string.